**Q: I'd love to give Claude Code a long task and go to bed. What should it be running in while nobody's watching?**

For unattended work with `--dangerously-skip-permissions` (Claude acts without asking first) or auto mode (a classifier reviews actions in place of the prompt), start with one of these:

- the preconfigured dev container
- any container or virtual machine
- the sandbox runtime, a beta research preview that isolates the whole Claude Code process without Docker

Each places file tools, MCP servers, and hooks inside the boundary. The built-in sandboxed Bash tool alone constrains only shell commands and is not sufficient for fully unattended runs in either mode. With `--dangerously-skip-permissions` on Linux or macOS, run as a non-root user, because Claude Code refuses to start with that flag as root.